**Telling the Claude API which deployment to run**

Tomasz looks after a dozen agent deployments for a regional library network. He is writing a small shell script that starts any one of them on demand, and he wonders where the name of the chosen deployment belongs: in a JSON body, in a query string or somewhere else.

With the Claude API's beta Run Deployment Now endpoint, it belongs in the URL path. The endpoint, `POST /v1/deployments/{deployment_id}/run`, has exactly one path parameter: `deployment_id`, a string holding the unique identifier of the deployment to run. His script can keep that identifier in a variable and place it between `deployments/` and `/run`:

```bash
curl https://api.anthropic.com/v1/deployments/$DEPLOYMENT_ID/run \
    -X POST \
    -H 'Content-Length: 0' \
    -H 'anthropic-version: 2026-10-21' \
    -H 'anthropic-beta: managed-agents-2026-04-01' \
    -H "Authorization: Bearer $ANTHROPIC_API_KEY"
```

Changing `DEPLOYMENT_ID` selects a different deployment.